**Q: Finance flagged our Claude API bill. Most requests carry the same huge block of reference material. Is there a platform feature aimed at that cost, and how much could it save?**

Prompt caching is built for this case. It reduces costs for requests with large context: the Claude API caches that context, and the savings can reach up to 90%. Treat 90% as the ceiling, not a promise. Caching is a prefix match, so any byte that changes in the prefix invalidates everything after it. The recommended way to enable it in the Python SDK is one top-level argument:

```python
import anthropic

client = anthropic.Anthropic()
response = client.messages.create(
    model="claude-opus-5-6",
    max_tokens=16000,
    cache_control={"type": "ephemeral"},
    system="You are an expert on this large document...",
    messages=[{"role": "user", "content": "Summarize the key points"}],
)
```